A `404` from the Claude API's `GET /v1/organizations/webhooks` does not have to mean that the path is wrong. This beta call, which lists webhook endpoints that belong to the organization, answers as though it did not exist whenever a request lacks its beta header. The first thing to check is therefore the `anthropic-beta` header, whose required value is `webhooks-2026-10-07`. A request that has it can still get `404` if Anthropic has not yet turned the feature on for that organization.

```bash
-H 'anthropic-beta: webhooks-2026-10-07'
```